PDF support for Claude is available on Amazon Bedrock's `bedrock-runtime` endpoint. That endpoint exposes two APIs, Converse and InvokeModel, and PDFs work with each of them. This sets PDF support apart from a feature such as compaction on demand (beta), which Bedrock offers through InvokeModel and not through Converse. An application already built on either API can therefore send PDFs to Claude without switching.